# Pull request: provision the EFS bucket with our own tooling

**Summary**

This PR adds the S3 bucket and KMS key for customer-owned storage under Enterprise Frontier Safeguards (EFS, beta, Claude Platform). We create AWS resources through an internal provisioning system, so we took the "own tooling" path, which builds from Anthropic's CloudFormation template.

**Where the inputs came from**

In the Claude Console, the **Create in AWS** step of the **Connect storage** dialog has two options we used. **CloudFormation** downloaded the template, and **Your own tooling** showed the external ID and the role ARNs. All of the template's settings are copied, because the Console's **Test setup** check compares parts of our setup with it. Each `${…}` placeholder now holds our value, and the partition is `aws`.

**KMS key**

It is single-region and symmetric, has rotation on, lives in the bucket's AWS account and region, and carries the template's key policy.

**Changes after self-review**

1. Default encryption first referred to the key by alias. It now uses the key ARN, because **Test setup** fails on an alias name, an alias ARN or a bare key ID.
2. Our provisioning defaults add an expiration rule to every bucket, and I disabled it here. The bucket holds the template's lifecycle rules and nothing else. The test fails if a required rule is absent or if some other rule expires objects.

**Request to reviewers**

Please put the key's policy and settings, rotation included, next to the template and compare them. For the key, **Test setup** establishes only that Anthropic can use it through Amazon S3, so a mismatch there could pass unnoticed.